**Q: Honestly, putting `protocolVersion` inside `_meta` feels like turning a metadata field into a junk drawer. Did the MCP authors not notice?**

They noticed and said so. SEP-2575 (created 2025-06-18), the proposal to make the Model Context Protocol stateless by default, moved handshake values into per-request `_meta` fields under the `io.modelcontextprotocol/` namespace, and its open questions admitted that this risks overloading `_meta` over time. It asked at what point top-level fields should be added again. One possible dividing line was suggested: required protocol-level fields such as `protocolVersion` might be better as top-level fields, while optional or extension-provided values would remain in `_meta`. This was raised as a matter for broader discussion, not adopted as a rule, so follow the current MCP specification when implementing.